**Q: Does the grant-rfp-writer skill make me re-enter my organization's details for every grant or bid?**

No. The grant-rfp-writer skill, part of Anthropic's Small Business plugin in the anthropics/knowledge-work-plugins GitHub repository, works from an organization profile that is built once and then read by every later step. The profile covers identity and registration, classification codes, capacity, programs and people. The skill's reference file, `org_profile.md`, gives the reason for building it: "Without it, every search is guesswork and every go/no-go is slow." In other words, both the search for opportunities and the go/no-go decision, meaning the choice of whether to pursue a given opportunity, depend on having the profile in place.